**Is an error result proof that a command won't execute?**

Not everywhere. Suppose a script's call would delete a build directory, and the Claude Managed Agents (beta) server closes that call with an error result in a session with async tools. It's tempting to treat the deletion as cancelled. That assumption is unsafe when the session uses a self-hosted sandbox, because a worker there may still execute the closed call, for example upon claiming the session again. Preventing the action has to rest on something other than the close.